**Q: I assume claude-for-legal's marketing-claims-review skill ships with a fixed list of disclosure rules for testimonials, influencer posts and free trials. Correct?**

No. For those fact patterns, which the skill calls "disclosure overlays," it gives Claude a research instruction. Claude is told to look up the currently operative disclosure requirements in the applicable jurisdictions, including any platform policies and sector-specific rules, and to verify that what it finds is current. The skill's stated reason is that "these regimes are updated frequently." The same instruction covers the fourth overlay, copy that shows atypical results. As with everything from the product-legal plugin, the resulting review is a draft for attorney review and not a legal conclusion.